A web research agent uses context editing, the Claude Messages API capability configured with edits such as `clear_thinking_20251015`, to manage its long runs. Its developer now wants smaller requests and steadier time to first token as runs grow.

Message Threads (beta header `message-threads-2026-08-12`) offers that by storing the conversation on the server, so each continue request carries only new messages. Threads don't support context editing, however. The single exception is `clear_thinking_20251015` with `keep: "all"`.

The developer should check the agent's edits before adding the `thread` field. If the only one is `clear_thinking_20251015` with `keep: "all"`, it can remain. Any other edit, or another `keep` value, means choosing between removing the edit and sending requests without `thread`. To shorten a threaded conversation, write a summary in the agent's code and send it as an ordinary message in a new create request with `system` and `tools`.